**Honestly, does it matter how carefully I answer the legal-builder-hub onboarding questions? I was going to breeze through them.**

It matters, because two features of the `legal-builder-hub` plugin depend on those answers. Both the starter-pack recommendation (the first set of community skills suggested to you) and the auto-updater's filtering read from the profile that the cold-start interview writes. Give generic answers and you get a generic starter pack: skills that are plausibly useful but not matched to your actual practice. Telling the hub what kind of lawyer you are and what you do most moves the result from "here are all the skills other lawyers have built" to "here's the set that matches your work," as the interview skill puts it.